A custom Agent Skill on the Claude API has two identifiers, and they serve different purposes. Messages API requests refer to it by an ID such as `skill_01AbCdEfGhIjKlMnOpQrStUv`, while the code execution container stores its files by name. If `SKILL.md` declares `name: dcf-analysis`, the files land in `/skills/dcf-analysis/`. Anthropic Skills follow the same convention with names like `pptx`. The general form of the location is `/skills/{skill-name}/`.